**Matching logged responses to their requests**

Lucía investigates slow Claude Code sessions for her platform team. She saves raw API traffic to a folder and pairs each response with its request by comparing timestamps. Her traces also don't show which effort level a call used.

Two OpenTelemetry changes in Claude Code 2.1.274 (September 17, 2026) address her problems. The `claude_code.llm_request` trace span gained an `effort` attribute, matching what the `api_request` event has, so effort shows up in traces as well.

The second change improved the output written when raw bodies go to a directory:

```bash
OTEL_LOG_RAW_API_BODIES=file:<dir>
```

Here `<dir>` is the folder she chooses. The release added an `index.jsonl` file to this output, plus the event attributes `request_body_id` and `message.id`. Together they link every response to its request file and to its transcript message, which replaces Lucía's timestamp matching.